**I found cai_touch and __ssid in my browser after using Claude on the web. Are these Anthropic's, and what are they?**

Both are Anthropic's own first-party cookies with security as their purpose. `cai_touch` is used on claude.ai and lasts 1 year, while `__ssid` is used on anthropic.com and claude.ai and lasts 13 months. Two more first-party security cookies belong to the same set. `anthropic-device-id` appears on claude.ai and console.anthropic.com with a 10-month lifespan, and `anthropic-consent-preferences` appears on anthropic.com, claude.ai and claude.dev for 1 year. All four are classed as Necessary cookies, the category that provides basic functionality of Anthropic's Services, so none of them can be refused.